A salesperson on an institutional desk flips to the end of the valuation pages wanting four things for a client call: the verdict, the expected price, what could move the stock and what could go wrong. In the Task 5 (Report Assembly) structure of Anthropic's initiating-coverage skill, part of the equity-research plugin in anthropics/financial-services, the Price Target & Recommendation section holds all four in 300-500 words. It gives a final rating of BUY, OUTPERFORM, HOLD, UNDERPERFORM or SELL. It states a price target with the percentage upside from the current price over a 12-month horizon. It lists 3-5 key catalysts with specific timeframes and 3-5 key risks to the price target with quantified impact. The repository's README says such output is draft analyst work product for review by a qualified professional, not investment advice.